# Self-check: four questions on server calls in an async tool loop

These questions cover the Claude Messages API when async tools share a request with server tools or the MCP connector. A *running result* reports that an async call is still in progress, a *late result* arrives for an earlier call in a later message, and a *wait call* is Claude's call to the wait tool.

**1. A response holds an `mcp_tool_use` block, and no later block in that response carries its `id` as `tool_use_id`. Did the call fail?**

No. The call is unfinished, and the API runs it when the next request arrives. A `server_tool_use` block follows the same test. The response's `stop_reason` determines what that next request contains.

**2. That response stopped with `pause_turn`, and a late result is ready. Should it go out now?**

It should wait. Return the paused response with no `user` message after it, then deliver the late result after the next response that isn't paused. The API would accept the result alongside the paused response, but Claude might take it for text in the other tool's output, tell the user, and wait.

**3. The stop reason is `tool_use` instead, with two `tool_use` blocks. How many `user` messages answer them?**

One. A call's first result in it may be a running result, and late results of earlier calls may join the message. If one of the blocks is a wait call, don't hold it.

**4. The stop reason is `max_tokens`. Is the response appended to the history?**

No. With an unfinished server tool or MCP connector call, any stop reason other than `pause_turn` or `tool_use` means the response stays out of `messages`.